Data may still leave a Claude Code cloud session's virtual machine after you turn its networking off, because Claude Code keeps its ability to talk to the Anthropic API. Keep that in mind when choosing how much the session can reach. In environments that Anthropic hosts, the VM starts out with limited network access, and disabling it is an option under the network access controls.